**Which KMS backs a CMEK key, and is the key bound to a user profile?**

Both questions are answered by the entry that the Claude Compliance API activity feed writes when a CMEK external key config is created. The backing KMS provider is reported as `"aws"`, `"azure"`, `"gcp"` or `"unspecified"` in `provider`. A bound user profile shows up as a tagged ID in the optional `user_profile_id`, and a null there means the key is not bound to one. In results from `GET /v1/compliance/activities`, this entry has the type `org_external_key_created`.